The settings page for Claude's link to an elevator maintenance firm's job tracker still says "Use connect tokens for this tunnel", and the engineer can't tell whether a normal update applies.

For an MCP tunnel in Claude Enterprise, that message or a **Beta token** fits two starting points, so the release that the install runs settles it:

- A `3.0.0-alpha` release of the chart follows the separate alpha-release upgrade.
- Release 3.0.0 or later that was upgraded from alpha follows the ordinary upgrade to a new release.

In both cases the research preview upgrade checks come first. On release 3.0.0 or later, the **Beta token** should not be rotated for an upgrade, since that disconnects the tunnel clients using it.

The other starting point for the ordinary upgrade is simpler: release 3.0.0 or later, whose page shows a **Connect tokens** section, no **Beta** badge and no **Beta token**.